**Q: Flume plugin for Claude: it's a single component, right?**

It has two. The Flume plugin, which finds and prices ceramic and porcelain tile and vinyl flooring for projects in the US, includes a component named Flume and another named `flume-search`. The Flume component connects to `mcp.tryflume.ai`. The `flume-search` component is meant for use when someone wants to buy, source or price that tile or vinyl flooring for a US project. Both appear under "What's included" on Flume's listing in the Claude marketplace on claude.com.